Egress rules for a wind-farm monitoring dashboard were written long ago and allow only TCP on port 443. Its developer is about to connect Claude to the turbine-data MCP server in the cluster and wonders whether that single opening is enough.

It is not. A Kubernetes cluster running the Anthropic Helm chart for MCP tunnels on Claude Platform (research preview, access by request) needs outbound connectivity to two destinations:

| Destination | Port | Protocols |
| --- | --- | --- |
| `api.anthropic.com` | 443 | TCP |
| the tunnel edge | 7844 | TCP and UDP |

A rule limited to TCP 443 can cover the first row only, provided it permits `api.anthropic.com`. The developer also has to allow port 7844 to the tunnel edge, and for both protocols, since opening TCP alone leaves the UDP requirement unmet.